**ZoomInfo's use of Claude and prompt generation**

ZoomInfo is a go-to-market platform that uses Claude to make actionable recommendations for its customers. Anthropic featured the company in its May 20, 2024 announcement of the prompt generator, the Anthropic Console feature in which Claude writes prompt templates from a task description. According to Anthropic, ZoomInfo's use of prompt generation helped significantly reduce the time it took to build an MVP of its RAG application, while also improving output quality.